**`built_in` and `custom` RBAC Roles**

`built_in` and `custom` are the nested attributes under `items.source` in the `anthropic_beta_rbac_roles` data source of the Anthropic Terraform provider, a public beta. According to that data source's documentation, `built_in` marks an RBAC (role-based access control) Role that Anthropic provisions, which the organization's administrators cannot change or delete. `custom` marks a role that the organization's administrators are able to change and to delete.